Amara directs a food bank on weekdays and helps run her family's bakery on weekends. In both places people have started trying AI on their own, and she wants training that fits a small team with a clear purpose.

Claude Academy offers a different AI Fluency course for each setting. For the food bank, "AI Fluency for nonprofits" (9 lessons, 1 quiz, 4 hours) covers research, writing, data analysis and organization-wide AI adoption. For the bakery, "AI Fluency for small businesses" (8 lessons, 1 quiz, 3.5 hours) is aimed at owners and staff and applies the 4D Framework to everyday tasks like research, customer data and operations. Both courses build on that framework, whose parts are Delegation, Description, Discernment and Diligence. Amara can find the two titles at academy.claude.com/all and send each team the one written for it.